On a printout handed round at an investment committee, Hiroshi sees a row of five growth rates under a heading for the pessimistic scenario, with nothing saying which year each one covers. Anthropic's dcf-model skill, from the anthropics/financial-services repository, is written to prevent that gap in the discounted cash flow models Claude builds. Each scenario block, whether Bear, Base or Bull, must have three structural elements. The first is a section header row of merged cells, such as "BEAR CASE ASSUMPTIONS". The second is a column header row showing the projection years (FY2025E, FY2026E and so on). The third is the data rows holding the assumption values. The skill marks the year row as mandatory, because without it users cannot tell which assumption value corresponds to which year.